Safeguards can block the summary that the Claude API tries to write when a message thread grows to its token trigger. The API still stops there, but it reports `"refusal"` where your code might expect `"compaction"`. A handler that branches only on `stop_reason` therefore misses the event. The dependable sign of threshold compaction (beta, `compact_20260112` edit) is a content block of type `compaction` in the response. Rely on that block as well when your code shortens history to the summary and the last three messages.